Deploying to the fleet is the Claude Desktop deployment option intended for a production rollout of Claude for Government. The agency's device management system, for example Intune, Configuration Manager, or Jamf, installs the app with elevated rights. It also pushes the bootstrap address, the setting that tells the app where to reach Claude for Government, as a configuration profile. End users therefore need no administrator rights to install the app.